The owner of a small design studio is asked by his accountants to let them review the studio's Ramp spending through Claude. He is curious where the records go and which details about his employees travel with them.

The listing for NumbersGame Ramp, the Claude marketplace plugin that lets accounting firms read a client's Ramp business, addresses both points. According to that listing, Numbers Game does not store Ramp records; they are read when the user asks and passed to Claude. The listing also says that employees' email addresses, phone numbers and bank details are never passed on. By that account, when his accountant asks about reimbursements, the records are read at that moment and handed to Claude without those three kinds of employee detail.